**Design note: the environment key and the network policies in `cma-sandboxes`**

Two controls in Anthropic's `cma-sandboxes` Helm chart limit what a Claude Managed Agents (beta) session can touch on a self-hosted Kubernetes cluster: who holds the environment key, and what the network policies allow.

**The key.** The operator places the environment key, together with the environment ID, in a Secret in the operator's own namespace before installing. After that, the dispatcher is its only holder. The dispatcher is the component that polls the environment's work queue, assigns a pod to each session and sends all of a session's messages to that session's sandbox. Sandbox pods don't hold the key. The namespace also needs the dispatcher's TLS certificate and Restricted Pod Security Standard labels in advance.

**The policies.** Every sandbox pod runs under gVisor behind the chart's network policies, with a filesystem and resource limits of its own. The cluster has to make this possible: it needs gVisor nodes, the Agent Sandbox controller from `kubernetes-sigs/agent-sandbox` (an add-on on GKE) and a network plugin that enforces NetworkPolicy. These requirements apply on GKE, on Amazon EKS and on other clusters. Private address ranges are blocked by the chart itself, and `egress.clusterCIDRs` extends the block to further addresses of yours, such as the Kubernetes API endpoint.

**How the policies can be lost.** `helm uninstall` on its own removes the policies and leaves session sandboxes running unprotected by them. The safe sequence stops the dispatcher and deletes the sandboxes first, following the order in the Removal part of the chart's install guide.